**Q: Before I install the Context7 plugin, I assume I need Node.js on my machine so it can run through npx. Is that right?**

No, neither one is needed. The Context7 plugin from the Claude marketplace, which provides Upstash's documentation lookup MCP server, does not depend on a local Node.js installation or on npx. It connects to a remote MCP server that Context7 hosts at this address:

```
https://mcp.context7.com/mcp
```

Because the plugin talks to that hosted endpoint, version-specific documentation and code examples come to you through the remote service. The step you should expect is a sign-in: when the prompt appears, you authenticate with Context7.